**Q: No Permission mode in my Chat conversation. What controls Drive approvals, then?**

The Google Drive connector's **Tool permissions** do. When Claude's message box shows both **Chat** and **Cowork**, a conversation you start in **Chat** doesn't have a **Permission mode** setting, so nothing is missing on your end. Claude follows the tool-level settings instead. To review them, open your connectors at claude.ai/customize/connectors/yours, select **Google Drive**, and find **Tool permissions**. Tools that make changes start at **Needs approval**. **Always allow** lets Claude use a tool without asking until you switch it back to **Needs approval**, and **Blocked** turns the tool off. On Team and Enterprise plans, an Owner or Primary Owner can limit these choices.